**The Google Drive changes feed**

The changes feed in the Google Drive API v3 is a cursor-based log of every modification visible to the user. That description comes from the Drive endpoint reference in the google-drive plugin of Anthropic's `anthropics/claude-tag-plugins` repository, a set of plugins that connect @claude to common SaaS services. A cursor is a token marking a position in the log, and the client asks for the changes made since that position. The reference calls the feed "the right way to sync incrementally instead of re-listing" files.